When a climbing gym's manager submits the weekly route-setting form, the backend makes one request to open an assistant run and another to hand it the task. If the second fails, an empty run sits waiting. Claude Managed Agents can do both at once through the optional `initial_events` array on session creation, whose events are processed in order. In the Python SDK:

```python
session = client.beta.sessions.create(
    agent=AGENT_ID,
    environment_id=ENVIRONMENT_ID,
    initial_events=[
        {"type": "user.message", "content": [{"type": "text", "text": "Plan this week's wall resets."}]},
    ],
)
```

Only `user.message` and `user.define_outcome` events are accepted, up to 50. Validation is all-or-nothing: one bad event means no session is created. With a non-empty list the session is created directly in `running`, so the backend should check `status` on the response instead of waiting for an `idle -> running` transition.